A principal investigator running a blinded trial wants to look at the data partway through, but his team asks who will see the treatment assignments. Section 9.4.6, Planned Interim Analyses, of the FDA clinical protocol template has the protocol settle this in writing. The template belongs to the clinical-trial-protocol skill in Anthropic's anthropics/healthcare repository.

Section 9.4.6 asks for the types of statistical interim analyses and halting guidelines (if any) that are proposed, including their timing. It asks who performs the statistical analysis and who reviews it, whether those people are unblinded, and how the blinding will be preserved. It is filled in if applicable and otherwise marked not-applicable. Since this trial plans a mid-study look, the investigator names the analyst and the reviewers, states their blinding status, and describes how the blind is kept.